# Decision guide: which `created_at.gte` should this run use?

Every read of Security posture activities from the Claude Compliance API Activity Feed calls `GET https://api.anthropic.com/v1/compliance/activities` with `activity_types[]=org_security_control_attestation_updated`, which limits the results to these activities. Adding `order=asc` puts the oldest first. The value that varies between runs is `created_at.gte`, the earliest `created_at` to read.

| Situation | Set `created_at.gte` to |
|---|---|
| Frequent scheduled run | 4 hours before now |
| Ordinary daily re-read | 15 days before now |
| Daily re-read, with no start time of a completed daily re-read on record | As far back as you need; the feed keeps activities for 6 years |
| Daily re-read, with more than a day passed since the latest recorded start | 15 days before that recorded start |

One tempting choice is absent from the table: the timestamp of the newest activity you hold. A Security posture activity can become queryable later than the feed's usual 1-minute indexing lag, and its `created_at` is then already in the past. A lower bound that only advances, or a saved cursor, has moved beyond it and never returns it. The fixed 4-hour window reads the recent past again on each run, and you drop whatever you already stored.

The daily run is an addition to the frequent one and uses the same loop. Its wider window also reads an activity that becomes queryable up to 14 days after its `created_at`.

Whichever row applies, calculate the value at the start of the run, express it in UTC, and URL-encode it. Keep it, the other filters and `order` identical on every page of that run. Under `order=asc`, sending a page's `last_id` as `after_id` returns the next page of newer activities.